After switching to a new laptop, Leon finds his slide decks in place, but the brand folder that he had added for Claude is missing. In Claude Desktop on third-party (3P), that folder is a design system: colors, type, logos, and rules in plain files, which any user can add on one computer in Settings.

His decks arrived because two transfer routes include designs and decks. The automatic import of earlier third-party sessions includes them in Claude Desktop 7.37095.0 or later, and a Claude Desktop export includes them in 18.19841.0 or later.

Both routes leave out the design systems that users added on the computer. To use his brand on the new laptop, Leon has to add the design system again on that device.